**`mcpdo auth/clear`**

`mcpdo auth/clear` is the `mcpdo` command that clears stored OAuth state, the saved result of authorizing against a Model Context Protocol (MCP) server. It is one of the ways to manage MCP Inspector auth state and is paired with `mcpdo auth/show <url>`, which prints an access token's decoded claims but never the token.

```bash
mcpdo auth/clear
```